With a stopwatch and a few test questions, the developer of a theater's box-office bot is trying to guess whether its long seating-policy prompt gets reused between calls. The Claude API reports this directly. Prompt caching serves a repeated prompt prefix from a cache, and `response.usage.cache_read_input_tokens` counts the tokens served that way. The test is to repeat a request with an identical prefix and read that field, as this TypeScript loop does:

```typescript
for (let i = 0; i < 3; i++) {
  const response = await client.messages.create({
    model: "claude-opus-5-6",
    max_tokens: 16000,
    cache_control: { type: "ephemeral" },
    system: seatingPolicy,
    messages: [{ role: "user", content: "Can I exchange my tickets?" }],
  });
  console.log(response.usage.cache_read_input_tokens);
}
```

Zero across the repeated requests means a silent invalidator is at work: something is changing the prefix unnoticed. Candidates include `Date.now()` or a UUID in the system prompt, non-deterministic key ordering, and a varying tool set.